An IT lead has been told to sketch, before a planning meeting, how Claude will be laid out across his agency. He has drawn the agency at the top, its bureaus in the middle and employees at the bottom, and he wonders whether the product has matching layers.

Claude for Government is organized as a hierarchy with three levels: tenant, organizations and users. The tenant sits at the top and represents the agency's overall deployment. Organizations form the middle level, and each one is a group of users who share a pool of seats and a set of policies. Users are the third level, and a user never belongs to more than one organization at a time. The IT lead can label the agency box as the tenant, each bureau as a possible organization and each employee as a user.